**Could a late text fragment show up after the full reply and mess up what I've rendered? I'm fairly new to Claude Managed Agents streams.**

Not on the same connection. For event deltas, the beta preview feature in Claude Managed Agents, the buffered event is the last thing a connection delivers for a given `id`. Once the buffered `agent.message` arrives, match it to your preview by `id`, throw away the text you accumulated from `event_delta` events, and render the message's content in its place. No straggler for that `id` will follow. A matching guarantee covers the beginning: a connection emits at most one `event_start` for each `event_id`, so a preview won't be announced twice. Both guarantees are stated per connection.